**What `metadata_only` exports**

`metadata_only` is the default value of `traces.content_mode` in the Anthropic Python SDK's OpenTelemetry tracing, which is in beta. In this mode spans omit prompts and responses and carry identifiers, timing, and token counts. Some text that you wrote is still exported, though: tool names and descriptions, agent names, MCP (Model Context Protocol) server names, and the `conversation_id` that groups the requests of a conversation. The alternative mode, `content`, adds the system prompt and the input and output messages to each span.